Once a Code session in Claude Desktop on 3P starts, its usage tags (beta cost labels) are fixed. For other chats and sessions, a user switches a value by selecting the tag in the title bar, and the switch counts from the next message, or a later message when Claude hasn't finished working. Where the administrator permits tags on chats and sessions, in Claude Desktop 19.28495.1 or later, users first attach one from the **+** menu, under **Tags**.